A dog-grooming chain worries that the booking assistant it pays for could run up a large AI bill. The assistant's developer offers to lower the spend limit on the workspace that sends the chain's requests.

For usage charged to the chain, that limit would do nothing. In Linked billing, the beta Claude Platform OAuth feature that bills Claude API requests to a customer's Claude organization, the spend limits you set for your organization and its workspaces don't apply to requests billed to a customer. Two limits on the customer's side do apply: the spend cap that the customer sets for your app, and their organization's monthly spend limit.

The developer should point the chain to the monthly spend cap, which a customer can set when approving the app. Once the cap or the organization's limit is reached, the Claude API refuses the request and never bills the developer instead.